Start with the smallest Zoom surface that correctly does the job, and add supporting pieces afterward only when they are actually required. That two-step rule governs how Claude is told to recommend an architecture among Zoom's integration options, which include the REST API, Webhooks and the Video SDK. It is the guiding principle of choose-zoom-approach, a skill in the partner-built Zoom plugin in Anthropic's knowledge-work-plugins repository.